Before choosing a model for a beekeeping journal app, a solo developer lists the habits of her chat code: it trims old hive reports and reformats earlier messages on each call. She needs to know which Claude models will care.

The relevant feature is preserved thinking, in which a `thinking` block's `signature` records the conversation before it and the Claude API requires a match when the block is sent back. It applies today to:

- Claude Fable 5.2 and Claude Fable 5.1
- Claude Mythos 5.2 and Claude Mythos 5.1
- Opus 5.5+
- Sonnet 5.5+
- Claude Haiku 5.5

The Prefix checks page lists these models and advises going append-only, which means adding new turns without altering what was already sent. On any of them, her trimming and reformatting would count as edits.